**Q: I inherited an MCP server that reads the client's roots. Until I migrate it, what is a well-behaved server expected to do with them?**

Roots are the directories and files that a Model Context Protocol (MCP) client exposes as relevant. A server that uses them SHOULD follow five practices. It checks that the client has the `roots` capability before using the feature. It handles cases where a root becomes unavailable. During operations it respects root boundaries, and it validates every path against the roots provided. Finally, it caches root information appropriately.

The protocol does not enforce root boundaries, so staying inside them depends on your server's code. Migrating is the right plan: Roots is deprecated as of protocol version `2026-07-28` in favor of tool parameters, resource URIs, or server configuration.